**We're about to send Claude a big pile of Message Batches API requests, and they all start with the same long instructions. What's the cheapest way to get prompt caching working for that?**

Write the shared prefix to the cache first, then send the bulk. Prompt caching stores a prompt prefix so later requests can reuse it, and the most cost-effective approach for batches uses the 1-hour cache lifetime:

1. Gather the message requests that share a prefix.
2. Send a batch with a single request that has this prefix and a 1-hour cache block. That request writes the prefix to the 1-hour cache.
3. Monitor the job, because you need to know when it completes.
4. Submit the remaining requests as soon as it finishes.

Cache hits in the Message Batches API remain best-effort.